**Q: My understanding is that Claude Tag pools everything it learns into one shared memory. So if we discuss a confidential customer escalation in our private channel, could details pop up in another team's channel later?**

That understanding is mistaken for private channels. What Claude Tag learns in a private channel is saved to that channel's notes only and never to workspace notes, the notes that Claude saves in public channels. Confidential context from your escalation therefore cannot surface in someone else's channel. From any other channel or DM, Claude behaves as if your private channel's memory does not exist. Your channel can still benefit from existing workspace notes, but it adds nothing to them.